`used_percentage` and `resets_at` are the two fields of `rate_limits.spend_limit` that a Claude Code status line script can count on whenever that object exists, since they come with every response. `used_percentage` ranges from 0 to 100 and goes above 100 once you exceed the limit. `resets_at` gives the moment the limit's period resets, in Unix epoch seconds. The `spend_limit` object applies behind a Claude apps gateway with spend limits and requires Claude Code v2.1.251 or later.